**Is there one fallback that covers every `async_tools_unsupported`?**

*My service can live without async tools if it has to. When creating a Claude Managed Agents session fails with this code, can I retry in a generic way, or must I parse the message?*

A generic fallback works: create the session again with the `async_tools` field omitted. In Managed Agents (beta), the code `async_tools_unsupported` arrives with status 400, and its message contains either `does not support async tools` or `is not available for this session`. Dropping the field fixes both. Read the message only if you want to keep async tools. For the first wording, choose a model that supports them. For the second, contact support.